The setup guide for a youth football league's software is being rewritten. Its PHP registration site and its Ruby fixtures mailer will both call Claude through the league's Google Cloud project, and the draft lists only the Anthropic SDK as a dependency for each.

One item is missing per language. For Claude Models on Google Cloud (Anthropic managed), which Anthropic operates and which authenticates with Google credentials, PHP and Ruby install a Google auth library beside the SDK. Both clients are in beta.

```bash
composer require anthropic-ai/sdk google/auth
```

```php
use Anthropic\GoogleCloud\Client;

$client = new Client();
```

```bash
gem install anthropic googleauth
```

```ruby
client = Anthropic::GoogleCloudClient.new
```

The library is spelled `google/auth` for Composer and `googleauth` for RubyGems. The guide should also tell volunteers to install the latest release of each SDK.